The first file a long-running agent reads can still be in its window at the end of the task, buried under hundreds of thousands of tokens of newer tool output, reasoning and notes. It has not been deleted, so it contends with the rest of that content for attention. In the Claude Cookbook's March 20, 2026 research run, which fit the 1M-token window of Claude Opus 4.6 and Claude Sonnet 4.6, this happened to `celegans_review.md`, read at turn 1. The cause was running the agent with no context management.